Amara administers Zoom Contact Center for a travel agency. A setting seems different from last week, and she would like a nightly job that pulls the record of operations into her own dashboard so she can look through it. She asks her developer for the narrowest permission that does this.

That permission is the classic OAuth scope `contact_center_operation_logs:read:admin`. A scope is a named permission that an app requests, and each comes with a list of associated APIs. The Zoom plugin's classic scopes reference, kept at `skills/oauth/references/classic-scopes.md` under `partner-built/zoom-plugin` in anthropics/knowledge-work-plugins, describes this one as "Read permission for Operation logs". Exactly one API is associated with it: List operation logs. Amara's developer adds the scope to the app and has the nightly job call that API.